**Dialogue: what the SDK leaves to you**

Two engineers are planning a desktop agent on the beta computer toolset, offered in Anthropic's Python and TypeScript SDKs. It will run on a machine that isn't a throwaway.

**Ines:** I assumed the SDK pauses on risky actions.

**Tomas:** It asks nobody. Our driver class implements tools, and each one starts out on. The SDK runs what our `confirm` callable approves. With no `confirm`, it runs everything, down to the last click.

**Ines:** Then `confirm` can block the Buy button.

**Tomas:** It can't see a button. It gets the tool name and the input, so a purchase shows up as a plain `left_click`, `type`, or `key`. We pick the tools to gate by looking at which applications Claude can get to.

**Ines:** I'd list the dangerous tools.

**Tomas:** A list like that approves whatever it omits, including tools we write later. Failing closed works the other way: auto-approve `screenshot`, `zoom`, `cursor_position`, and `wait`, which have no effect on the desktop, and ask about the rest.

**Ines:** Does the SDK at least validate arguments?

**Tomas:** We shouldn't count on it. `duration`, `repeat`, and `scroll_amount` aren't capped. The driver checks the fields it uses and raises `ToolError`, or throws it in TypeScript. Claude reads that message and can send a corrected call.

**Ines:** So what's on our list?

**Tomas:** Five steps: isolate the desktop, gate real-effect actions with `confirm`, keep terminals and launchers off unless the task needs one, refuse input the desktop shouldn't honor, and treat the screen as untrusted. The SDK applies the second through our callable. The driver and deployment own the others, and the computer use tool's security considerations still hold.